A freelance journalist already has a JSON file listing the factual statements in her article. She has no multi-step process to run and simply wants each statement challenged and scored.

The Vouch plugin's vouch-verify fits this narrower need. It runs the vouch adversary, the component that checks claims, against a list of Claims and writes verified verdicts. It is meant to be used standalone, without `/vouch-run`, when someone already has a JSON file of claims and wants survival scores attached.

The alternative route goes through a full pipeline, where vouch-run executes stages and optionally calls vouch-adversary on Claim objects. Because her claims exist already, she can skip the pipeline and point vouch-verify at her list, getting back verdicts and survival scores for the statements she wrote down.